# Admin checklist: governing Claude's access to connected tools

Anthropic's article "More ways to work with Claude: Sheets, Whiteboards, and Interactive Connectors" lists the controls and protections that apply as Claude connects to more tools. Connectors are the links between Claude and the apps a company uses. Plan conditions differ from item to item.

**Decisions to make**

1. **Choose who gets what.** Admins on Enterprise plans decide who can use which products and connectors.
2. **Set spending boundaries.** Enterprise admins also set spend limits for the organization at a granular level.
3. **Consider Claude auto-connect.** This feature was announced in beta on eligible Team and Enterprise plans. It makes connecting an app like Notion, Atlassian or Dropbox a one-time setup, after which employees are connected the first time they use the tool in Claude, instead of connecting each one individually.
4. **Limit connector actions.** Claude works within a user's existing permissions whichever way a tool is connected, and admins can narrow what each connector does. Anthropic's example is letting Claude read Slack without being able to send messages on the user's behalf.
5. **Arrange monitoring.** On Enterprise plans, security teams can see how Claude is being used through audit logs and a Compliance API. The API works with more than 100 security and compliance tools, Splunk and CrowdStrike among them.

**Protections that Anthropic describes as built in**

- Data from Enterprise organizations is encrypted both in transit and at rest.
- Each cloud session in the new Claude experience on Enterprise runs in its own isolated virtual machine, and connector credentials are kept outside that machine.

Anthropic said it is continuing to harden these protections as Claude takes on longer, more complex work.